**Step 4 of Intake & Assessment: Get Detailed Policy Criteria**

Step 4 of the Prior Authorization Review skill's Intake & Assessment subskill (anthropics/healthcare) runs if a coverage policy was found during the Step 2 validation. Claude retrieves the details of the LCD or NCD, the Medicare coverage policy, with a tool from the CMS Coverage MCP Connector:

```python
lcd_details = cms_lcd_details(
    lcd_id="[LCD_ID]",
    include_codes=True
)
```

From the result it extracts four things: the coverage criteria to be met, the covered indications (diagnoses), the documentation requirements and the exclusions.